**Keywords That Pointed a Support Ticket to the Technical Route**

Words like "export," "data" and "bulk export," together with a customer's remark that he had already looked through the docs, were the evidence an LLM gave for treating a ticket as a technical matter. It reasoned that explaining the export process took technical knowledge, so the message was a how-to question and did not belong with billing, account or general product inquiries. This justification appeared as the "Routing Analysis" printed by the selector step, the call that classifies each ticket, in the routing example of the Claude Cookbook notebook "Basic workflows," dated December 19, 2024.